**Q: My interrupt went through without an error, yet I can't find it anywhere in the session's event list. This is Claude Managed Agents (beta), and the session had just run into its spending cap.**

That is expected. A `user.interrupt` sent while the session is paused at its budget (`stop_reason: budget_reached`) is accepted and then ignored. It is never persisted, so there is nothing to find, and it changes nothing in the session.

Outcomes, the rubric-graded loops started with `user.define_outcome`, are unaffected too: an active outcome isn't marked as interrupted at a budget pause. Outside a budget pause, interrupting a session with an active outcome marks `span.outcome_evaluation_end.result: "interrupted"`.